**A shell command overwrote a protected memory without an error**

An agent appends a line to a memory file with a shell command, and the command goes through, although the store was meant to be protected. This is expected in Claude Managed Agents self-hosted sandboxes (beta). Shell commands run via `bash` are not blocked locally, and neither are custom tools or MCP servers served from the sandbox. The appended line exists only on disk and will never be stored. The protection in question, `access: "read_only"`, is applied locally by the `write` and `edit` tools and does not extend to these other routes.